If a page in Claude's Organization settings seems hidden after the menu update on a Team or Enterprise plan, it may be grouped under a section. Select the name of that section, for example Products, and its pages are displayed. A page that a person could not see under the old menu will still not be listed for them, because the new Organization settings menu shows each user only the pages they had previously.